Anthropic's privacy-preserving analysis tool enables bottom-up discovery of AI usage patterns. It works by distilling user conversations into high-level usage summaries, with "troubleshoot code" and "explain economic concepts" as two examples. Anthropic used the tool for the AI Fluency Index, its February 2026 report on how people develop AI collaboration skills in Claude.ai conversations.